Committing a business owner's cash and writing to suppliers in that owner's name are both actions that need the owner's clear consent. For this reason, Claude is told to wait for an explicit yes before a purchase order or a vendor email happens, even once the buy list of items to reorder has been approved. The rule appears in `po_drafting.md`, the PO drafting reference of the inventory-planner skill, which is part of Anthropic's Small Business plugin in the anthropics/knowledge-work-plugins repository on GitHub.